**Q: Can our agency get Claude Code or Claude Desktop through the cloud provider we already have? And what happens with FedRAMP if we do?**

Anthropic lists Claude Code and Claude Desktop as available to government organizations through their own cloud. On authorization, its Claude for government page says: "Available through your cloud. FedRAMP High follows your region". In other words, whether FedRAMP High applies in this setup is tied to the organization's region. This option is listed separately from Claude for Government, Anthropic's FedRAMP High authorized product, which runs in the Claude Desktop app connected to a dedicated government environment inside Palantir's FedRAMP High boundary.